A major-version upgrade of `@anthropic-ai/sdk` is how a TypeScript project adopts a newer Claude API version. The API version applies to every request that the Claude API receives, and the Anthropic TypeScript SDK uses the one that was current when the installed major version was released. Installing a new major version is what brings the newer API version. As an example, SDK 1.0.0 is the first release on API version `2026-10-21`.